**Impatient users keep typing while tools are running, and I worry Claude will drop the current job for the new message. What's the recommended handling?**

Relay the text so that it joins the ongoing work. With the Claude Messages API on a model such as `claude-opus-5-6`, wait for the next tool result and append the user's follow-up after it as a `role: "system"` message. Claude can then fold the input into what it is already doing rather than reading it as a fresh request to switch to.

Two models take a different placement. On Claude Sonnet 5.5 and Claude Haiku 5.5, keep the follow-up inside the `user` message that carries the tool results, adding it as a `text` block after the last `tool_result` block.